**How Claude Code 2.1.51 kept large tool output from using up context**

To use less of the context window and let conversations last longer, Claude Code started sending more of its large tool results to disk on February 24, 2026. A result of 70K characters shows the difference: it fell under the old 100K cutoff but exceeded the new one. Version 2.1.51 set the cutoff for persisting tool results to disk at 50K characters.